An untargeted `terraform destroy` is refused on a Claude Enterprise Frontier Safeguards (EFS) S3 setup, since the key, bucket, bucket settings and policy are marked `prevent_destroy`. Deleting one of those blocks lets the next apply destroy the resource, unless `terraform state rm` ran on it first. To end Anthropic's access, read "Stop using your bucket" in the documentation, then remove the seven roles and their policies using your original region and values (plus `user_profile_id` if used):

```bash
AWS_REGION=us-east-1 terraform destroy "-target=aws_iam_role.anthropic" \
  "-target=aws_iam_role.transcripts_and_review" \
  -var "bucket_name=<bucket name>" -var "organization_id=<organization id>" \
  -var "region=us-east-1"
```

Transcripts and review files still expire; retained data remains until you delete it.